**When coding speeds up and process does not**

A team may find that AI now produces its code far faster than once seemed possible, while the processes surrounding that code have lagged behind. This gap between the speed of AI coding and the slower rate of process change is the issue taken up by the AI-native SDLC playbook, a Claude Academy course about the software development lifecycle (SDLC) across its Plan, Design, Build, Test, Deploy and Maintain stages.